# Four Steps to Stop Tools from Stalling a Claude API Agent

This procedure is for an application that executes its own tools in a Claude API agent loop. The code is Python.

**1. Run parallel calls together.** With parallel tool use, Claude calls several independent tools in one response. Confirm that the code doesn't disable parallel calls, then replace the loop with concurrent execution:

```python
import asyncio

async def run_all(calls, run_tool):
    # run_tool is the application's own async function
    return await asyncio.gather(*(run_tool(c) for c in calls))
```

Send all results back in a single user message, ahead of any text. Leave tools sequential when side effects or ordering requirements demand it.

**2. Start read-only tools early.** When the response is streamed, each tool call closes with its own `content_block_stop` event. An independent, read-only tool can begin at that event, before the rest of the response arrives. Normally the stop reason is checked before any tool runs, and this step deliberately breaks that rule, which is why tools that write or change anything are excluded. Validate the parsed input against the tool's schema before starting. If the final stop reason is anything except `tool_use`, throw the result away.

**3. Shorten the tools themselves.** Cache the results of lookups that repeat, and add timeouts. Where the task allows, take a slow tool off the critical path, the chain of steps that the response waits on.

**4. Use async tools for slow custom tools.** The application replies to the call right away, so Claude keeps working while the tool is still running.

Time each change and check its quality on an eval.